**When server-provided skills reached general availability**

A team that wants an MCP server to supply skills to Claude Code may need to know the status of that feature. It moved to general availability on December 18, 2026, with version 2.1.353. The Claude Code release notes for that version recorded the change with the words "Skills from MCP servers are now generally available."